# The name "steward" in Claude Code: a command, a file, and a possible clash

Three different things in a Claude Code project can carry the name `steward`, and telling them apart resolves most confusion about it.

The first is the built-in `/steward` command. It starts a watch on a pull request that's already open, meaning that Claude keeps working on that pull request from your session.

The second is a repository's `.claude/skills/steward/SKILL.md` file. Both PR Steward and the watch treat its contents as instructions, so leave it as it is. It never causes the messages about a custom `/steward` not loading. When such a message appears, search for a different skill or command that has the name.

That other skill or command is the third thing. In versions before v2.1.346, Claude Code reported clashes of this kind as `Not loaded: custom /ship, /steward`, `Not loaded: your /ship`, or `Not loaded: a custom /ship`. The remedy for those three messages is to rename the custom skill or command and restart Claude Code.

A custom `steward` can also keep its name if you turn the built-in commands off, which Claude Code v2.1.331 or later allows through the `CLAUDE_CODE_DISABLE_SHIP` environment variable and a restart. That variable disables the built-in `/ship` too. Afterward, type `/` at the prompt and look for your command's description or first line to see that it loaded. One more check applies when the repository also contains `.claude/skills/steward/SKILL.md`: two items then share the name, so find out which one runs.